A team unsure which Claude model to try first can work in either of two directions, and Anthropic's documentation on model selection describes both. One direction climbs from the most cost-effective model through higher classes until quality is good enough. The other, Anthropic's default advice, begins at the most intelligent generally available model, tunes performance and cost with effort level, and tests lower tiers when a use case is more sensitive to latency or cost. Michael Segner set out this advice on July 24, 2026, in "Claude models explained: choosing the best model for your use case."